All that a music festival's scheduling coordinator sees is a spinner while the agent rearranges stage slots. She asks for the agent's words, and for a note each time it reaches for a tool.

A Claude Managed Agents session streams both as typed events. In the Anthropic Go SDK (under `client.Beta`), `AsAny()` turns the current event into its concrete type. A message event carries blocks in `event.Content`, whose `Text` gets printed, while a tool-use event gives the tool's name in `event.Name`.

```go
current := stream.Current()
switch event := current.AsAny().(type) {
case anthropic.BetaManagedAgentsAgentMessageEvent:
    for _, block := range event.Content {
        fmt.Print(block.Text)
    }
case anthropic.BetaManagedAgentsAgentToolUseEvent:
    fmt.Printf("\n[Using tool: %s]\n", event.Name)
}
```

This switch runs inside the `for stream.Next()` loop over the stream from `client.Beta.Sessions.Events.StreamEvents`, next to the cases for idle, error and terminated events.